Every digest from the reg-feed-watcher skill, part of the regulatory-legal plugin in Anthropic's claude-for-legal repository, closes with a footer headed "Verify citations before relying on them." It warns that the regulatory citations were AI-generated, have not been checked against a primary source, and are sometimes fabricated, misquoted or stale. Before acting, the user is told to confirm accuracy, effective date and current status against Westlaw, the firm's research platform or the issuing authority's website. Items whose source tags say `verify` carry higher fabrication risk and should be checked first.